An IDE's auto-import offers two identical-looking suggestions for `BatchCreateParams`, and a developer building a sports club's match-report generator picks one at random. The types then don't fit the call.

Both suggestions are real. In the Claude Java SDK, the params classes for the Message Batches API (asynchronous processing of Messages API requests) have the same names in a standard package and a beta package. That covers `BatchCreateParams` and `BatchResultsParams`. The client path decides which import is right:

```java
// for client.messages().batches()
import com.anthropic.models.messages.batches.BatchCreateParams;
```

```java
// for client.beta().messages().batches()
import com.anthropic.models.beta.messages.batches.BatchCreateParams;
```

If the match reports need no beta feature, the first import goes with the standard path. If they do need one, the batch goes through `client.beta().messages().batches()` with the second import. The params names offer no hint, since only result classes such as `BetaMessageBatch` carry a `Beta` prefix.